The session's sandbox holds the files that all agents of a Claude Managed Agents workflow run (beta) work with. A workflow run is one execution of a program that an agent wrote to run many agents. Each of those agents has a session thread to itself, yet the files are common to them, since every agent in the run works in the same sandbox.